The executor, in the Claude Platform browser use tool, is the part of your application that drives the browser and produces tool results. When Claude issues a call such as `navigate` or `read_page`, the executor carries it out against your own browser automation. Every call is handled this way, and Anthropic runs none of them on its side.